A consultant closed her terminal window after a short tau2-bench test and lost the summary panel. She still wants to see the output tokens and cost, to confirm that her thinking and effort settings reached the model.

The eval-audit-and-sweep skill from Anthropic's "Picking the Right Model" workshop offers a Python one-liner that reads the same check from disk:

```bash
python3 -c "import json,glob; p=sorted(glob.glob('data/simulations/*/results.json'))[-1]; d=json.load(open(p)); s=d['simulations'][0]; out=sum((m.get('usage') or {}).get('completion_tokens',0) for m in s['messages'] if m.get('role')=='assistant'); print('file:',p); print('output_tokens:',out); print('cost:',s['agent_cost'])"
```

It sorts the matching `results.json` paths and takes the last one, then looks at the first simulation only. It totals `completion_tokens` across assistant messages, with `(m.get('usage') or {})` covering messages that lack usage. Finally it prints the file path, the output tokens and `agent_cost`. This is the alternative to reading the `Agent Performance Metrics` panel.